A build engineer at a publishing company maintains a list of dependency versions for everything her team deploys. A colleague has just added an agent demo that runs on Modal, and she needs to record which Anthropic library release it expects and whether a future major release could slip in on the next deploy.

The Modal self-hosted sandbox demo in Anthropic's claude-quickstarts repository pins the Anthropic Python SDK the same way in both of its images:

```
anthropic>=2.0.0,<3
```

That range accepts version 2.0.0 and later 2.x releases and excludes version 3 and above. The demo consists of two Python files, the webhook app `modal_sandbox_webhook.py` and `sandbox_runner.py`, which runs inside each Modal Sandbox. Editing either Python file requires a redeploy with `modal deploy modal_sandbox_webhook.py`.